"Enterprise App Deployment (Account-Wide Install / Approval)", a guide in the Zoom plugin of Anthropic's knowledge-work-plugins repository, sets out two things to clarify upfront. One is the kind of app: an internal app for a single account, or a public Marketplace app. The other is what the customer wants from installation, for which the guide gives three possibilities. These are admin pre-approval followed by user install, account-level installation, and restricting installs to specific users or groups.